**Q: Is there a standard trick for getting Claude to check its own work inside an Agent Skill?**

Yes, build a feedback loop into the Skill's instructions. The common shape is "run validator → fix errors → repeat." The validator is whatever can judge the result: a script, or a reference document that Claude compares the work against. Write the steps so that a failed check sends Claude back to fix the problems and validate again, and state plainly that Claude moves forward only after validation passes. This loop greatly improves the quality of what the Skill produces, and it surfaces errors early in the process.

```markdown
1. Produce the work
2. Run the validator
3. If it fails: fix the errors, then validate again
4. Only proceed when validation passes
```